A white-label chatbot builder sells to agencies, and each agency serves Claude onward to its own clients, such as hotels and car dealers. One agency asks whether a hotel chain that it serves can have the same arrangement for safety data that the builder offers its direct customers.

The arrangement is Enterprise Frontier Safeguards (EFS), in beta for customer traffic on Claude Platform. It sends Sealed Safety Data, which is encrypted copies of prompts and responses, to a bucket that the company or its customer holds.

The answer for the hotel chain is no. When a company's customers serve Claude to customers of their own, those second-level customers can't get EFS through the company. The builder should tell agencies that its EFS offering doesn't extend to their clients.